**Q: I heard Spotify's first tries at using LLMs for code migrations mostly flopped. True?**

Yes, by Spotify's own account. Niklas Gustavsson, Chief Architect and VP of Engineering, said the company tried applying LLMs to automated migrations pretty much as soon as the early models came along, and that early on it didn't work all that well.

He gave two causes in his Office Hours conversation with Boris Cherny. One was that the models of that period weren't good enough. The other was Spotify's own method, which he called very naive: the team basically put the code in front of the model and tried to get it to one-shot the change, meaning produce the whole change in a single attempt. "So that didn't work," he said.